**Q: My Zoom Meeting SDK listener on Windows won't compile. C3668, something about override. What does it mean?**

A: The full message is `Error C3668: method with override specifier 'override' did not override any base class methods`. The compiler found a method you marked `override`, looked in the base class, and found nothing there for it to replace. The build-errors guide for the Windows Meeting SDK, part of the Zoom plugin in Anthropic's knowledge-work-plugins repository, gives two causes. Your method's signature may not exactly match the one in the base class. Or the method may not exist in the Zoom SDK interface at all, and the guide says the usual reason for that is conditional compilation, meaning the SDK only declares the method when a preprocessor condition holds. Check both before changing anything else.